Keeping Enterprise Frontier Safeguards (EFS) requests apart from non-EFS requests relies on a different unit depending on where Claude is called. On Claude Platform, that unit is a workspace. On Claude Models on Google Cloud (Google managed), where EFS is in beta (Preview), a platform uses one project only for end customers with EFS and sends its own traffic, and that of end customers without EFS, through other projects. The separating unit there is the Google Cloud project.